A sports-statistics startup has not yet picked a cloud provider. Its match-report parser relies on Claude replying in a fixed set of fields, and the founders worry that this need will make the hosting decision for them.

The feature they rely on, structured outputs, makes Claude's responses follow a developer's schema, and it has stable status on seven platforms:

- Claude API
- Amazon Bedrock
- Amazon Bedrock (bedrock-runtime)
- Claude Platform on AWS
- Claude Models on Google Cloud (Anthropic managed)
- Claude Models on Google Cloud (Google managed)
- Microsoft Foundry

An AWS route therefore has three stable options, a Google Cloud route has two, and Microsoft Foundry and the Claude API are stable too. The parser still needs a model that supports structured outputs, such as `claude-opus-5-6` or `claude-sonnet-5-6`. Claude 5.5 and earlier models come with separate structured outputs guidance.